**Design note: choosing one model for a multi-platform deployment**

Our chat service lowers effort for simple follow-ups by inserting a `role: "system"` message with `output_config.effort`. This is per-message effort, a beta of the Messages API whose model support is selective and varies by platform. We want a single default model that keeps the feature wherever we deploy.

We started from the widest list. The Claude API, both Google Cloud options (Anthropic managed and Google managed) and Microsoft Foundry (hosted on Anthropic) share ten models: Claude Fable 5.2 and 5.1, Mythos 5.2 and 5.1, Opus 5.6, 5.5 and 5, Sonnet 5.6 and 5.5, and Haiku 5.5.

Next we applied the narrower platforms. Microsoft Foundry (hosted on Azure) supports five models: Claude Opus 5.5, Opus 5, Sonnet 5.6, Sonnet 5.5 and Haiku 5.5. That removes every Fable model, every Mythos model and Opus 5.6.

Amazon Bedrock, in the listing separate from `bedrock-runtime`, supports only Claude Fable 5.1, Mythos 5.1 and Opus 5.5. Compared with the five Azure-hosted models, a single name survives: Claude Opus 5.5. The remaining platforms, Amazon Bedrock (`bedrock-runtime`) and Claude Platform on AWS, both include it.

**Decision.** The default is `claude-opus-5-5` (its Claude API ID). Claude Opus 5.5 is the one model listed for per-message effort on all platforms that offer the feature. A deployment that wants another model must first confirm it against its own platform's list.